Bringing email, Instagram, Facebook Messenger or WhatsApp Business into a Chatway inbox has a dedicated skill in Shopify Customer Support by Chatway, a plugin listed in the Claude marketplace. Its description says it checks for channels that are connected already and sets out the requirements of each one. The skill is named `chatway-connect-channels`.